**Reviewing our Managed Agents Kubernetes setup: is there anything on the network side that the chart leaves for us to handle, whichever cluster type we pick?**

Yes, the nodes themselves. The `cma-sandboxes` Helm chart for Claude Managed Agents (beta) puts each sandbox pod behind network policies, but those policies don't cover the ports that the cluster's own nodes listen on. This holds on every cluster: GKE with or without Dataplane V2, Amazon EKS, and the rest. Choosing the `fqdnGke` egress mode, the host allowlist for GKE with Dataplane V2, doesn't change it.

Isolating the nodes is therefore your job as the operator. The chart's install guide in the `anthropics/anthropic-cli` GitHub repository covers it under "Node isolation you own."